Marcus runs IT for a chain of hardware stores. His script has to do two things in Zoom Phone: add a set of audio items, and add one item that is converted from written text to speech. He wonders whether a single write permission handles both.

According to the granular scopes reference in the Zoom plugin for Claude (`partner-built/zoom-plugin` in anthropics/knowledge-work-plugins), the two Audio Library endpoints list different OAuth scopes. "Add audio items" uses `phone:write:batch_audios`. "Add an audio item for text-to-speech conversion" uses `phone:write:audio`.

Both scopes are also listed with `:admin` and `:master` suffixes:

```
phone:write:batch_audios:admin
phone:write:batch_audios:master
phone:write:audio:admin
phone:write:audio:master
```

Because his script calls both endpoints, Marcus writes down a `batch_audios` scope for the first and an `audio` scope for the second.